Priya operates build infrastructure at a logistics company that uses GitHub Enterprise. Her session runners fail to clone because the repository address they receive doesn't match how her machines reach the git server, and she is tempted to edit addresses by hand.

She is running a Claude Code self-hosted environment (public beta on Team and Enterprise plans), where runners inside her network execute cloud sessions. Repository URLs reach a runner from the control plane as HTTPS with the git host's hostname. For GitHub Enterprise, that is the hostname configured for the GitHub Enterprise integration on claude.ai.

Two runner flags rewrite those URLs before the clone: `--git-host-rewrite` swaps the hostname, and `--git-ssh-rewrite` converts the URL to SSH form. Both can be repeated. If Priya needs full control over how code is checked out, she uses a `checkout` lifecycle hook instead.